**What columns does the threat model in the vulnerability agent cookbook use for its attack surface table?**

The Claude Cookbook recipe "The vulnerability detection agent" (published April 22, 2026) uses the Python Claude Agent SDK with `claude-opus-4-7`, and shows a refined `THREAT_MODEL.md` that the agent wrote for a small demo C program, `canary`. The attack surface appears in a table titled "Entry points & trust boundaries", which has four columns:

```
| entry_point | description | trust_boundary | reachable_assets |
| --- | --- | --- | --- |
```

One row, for example, has the entry point `parse_bravo` payload (`B` prefix), the description "bytes 1..n copied into a 16-byte stack buffer", the trust boundary "untrusted file → stack", and the reachable assets return address, saved frame pointer and stack canary (if enabled).